**Same request body, lower level**

This Messages API request names no effort level, so Claude Opus 5.6 handles it at `medium`:

```json
{
  "model": "claude-opus-5-6",
  "max_tokens": 4096,
  "messages": [{ "role": "user", "content": "..." }]
}
```

The equivalent request ran at `high` on Claude Sonnet 5, Claude Sonnet 5.5, and Claude Opus 4.5, 4.6, 4.7, 4.8 and 5. You can try out several levels, or hold on to the earlier one by giving the value `high` to `output_config.effort`. Java and PHP spell that field `outputConfig.effort`, while C# and Go use `OutputConfig.Effort`.